**Q: What can Personal Finance in Claude actually do with my transactions?**

Anthropic's November 5, 2026 announcement of the beta describes several tasks. Personal Finance in Claude, the feature that works from your connected bank and card accounts, can add up your spending across those accounts. It can point to charges that hit twice, and it can flag a bill that has crept up. It can also build two kinds of views for you: a spending chart, or a calendar of what's due. Someone with a bank account and a card connected could, for example, ask for total spending across both, or ask whether anything was charged twice.